**One engine for three newsroom chores**

A local news site wants to summarize council minutes, answer reader questions, and draft event blurbs. The developer expects to need three separate tools and has to explain to the publisher why one might do.

All three chores match what a large language model (LLM) can do. LLMs are AI language models with many parameters, trained on vast amounts of text data. They can generate human-like text, answer questions, summarize information, and more.

Claude, the AI assistant built by Anthropic, is based on such a model. That underlying LLM has been fine-tuned, meaning trained further on additional data, and also trained using RLHF (reinforcement learning from human feedback), which steers a model toward behavior consistent with human preferences. The developer can send each chore to Claude through the Claude API with its own prompt.